Picture a Claude Code session that spawns two subagents, meaning parallel Claude instances handling subtasks, each in its own git worktree. One works in `packages/api/`, the other in `packages/web/`. Neither has to receive the full repository: a lightweight checkout is enough, and the `worktree.sparsePaths` setting provides it. Because a single list applies to every worktree in the session, both directories must appear in it:

```json
{"worktree": {"sparsePaths": ["packages/api", "packages/web"]}}
```